Budgeting for a refusal retry on the Claude API should include a prompt cache write. A retry on another model starts with a cold cache, so the prompt gets written to that second model's cache, and the write has a cost. Whether you can avoid it depends on the model: on models that return a token, the application can redeem fallback credit to avoid the cost of that write.